**Q: My understanding is that the Champion Kit maturity report scores teams, not individual engineers. Have I got that right?**

You have. The command `/champion-kit:maturity`, from the Champion Kit plugin for Claude Code, scores your organization on the kit's steps of AI adoption, with evidence, and writes a polished, shareable HTML report named `ai-maturity-report.html`. The plugin's README states, "It never ranks people," and says the maturity report covers teams.

Work with one individual goes through `/champion-kit:climb`. That command helps one person pick a next step, and according to the README the result stays between that person and the champion.